Organization instructions are configured by someone with at least an Owner role on a Claude Team or Enterprise plan. The Owner finds the Organization instructions section, enters the instructions in the text area, and clicks "Save changes." The text can be at most 3,000 characters long. Saved changes may take up to an hour to take effect across Claude products.